Anyone comparing Claude's bash and text editor tools before and after February 24, 2025 would have found matching functionality. The update changed a dependency: the earlier versions were coupled to the computer use system prompt, and the new ones stood independent of computer use. The Claude API versions that made this separation were named `bash_20250124` for bash and `text_editor_20250124` for the text editor.